A copywriter at an agency suspects that her client's LinkedIn ads promise one thing while the page people land on offers another. She has the client's signed-off screenshots of the ads and wants a structured critique. The `linkedin-ads-creative` skill in the LinkedIn Ads Optimizer – Automations.app plugin for Claude covers this. According to Automations.app, it audits LinkedIn B2B ad creative, formats, copy, landing pages and offer-message match, the last of which is the mismatch she suspects. The skill works "from approved screenshots or existing assets," so the material she already holds is the kind of input it is described as using. The plugin's skills are read-only, and it makes no account writes, uploads or spend, so the audit leaves the live ads unchanged.